A duplicate Claude Tag Bundle is the result of blindly retrying a Bundle creation request, since each repeat makes another Bundle. The safe recovery after a timeout or a `5xx` error is a short wait followed by listing the organization's Bundles, and only then a resend if it is still needed. An idempotency key can't replace that step, because the Claude Tag API (in beta, available only to Claude Enterprise organizations) takes no `Idempotency-Key` on any of its endpoints.